Every Monday, an operations director at a logistics company clicks through several dashboard tabs, exports the numbers and builds her own chart, only to learn how much her staff used Claude last week. Analytics chat removes those steps. It is a feature of Claude's Enterprise plan that accepts questions about an organization's usage in plain language. She types something like "How did our key metrics change week over week?" and Claude runs the right query against her organization's data. The reply contains a chart and a short summary of what Claude found, with no tab hunting or data export needed first. To use analytics chat, her account needs the same permissions as the rest of the analytics dashboard.